MCP server names, which identify servers in requests that use the MCP connector, can cause a 400 error on Claude Opus 5.6 because the model rejects some of them. One rejected example is `localhost:8080`, a name containing a colon. A short name built from ASCII letters, digits, hyphens, and underscores needs no change, so `example-mcp` keeps working after the migration.